The Meeting Details Report and the Meeting Participants Report are the two per-meeting report endpoints that the REST API Reports reference of the partner-built Zoom plugin (in anthropics/knowledge-work-plugins) lists for Zoom. The Meeting Details Report uses:

```bash
GET /report/meetings/{meetingId}
```

The Meeting Participants Report adds one path segment:

```bash
GET /report/meetings/{meetingId}/participants
```

In both paths, `{meetingId}` is a placeholder for the ID of the meeting being reported on.